**Q: Will Claude Tag just start using my inbox if I ask something in a channel, or does it check with me first?**

It checks first. Personal connectors are tools like your inbox or calendar that you set up in your own Claude account, usable in channels where the feature is available to your organization. Before Claude uses them, it shows a prompt visible only to you:

- **Allow:** Claude posts responses directly, holding any that look sensitive for your review. That check can miss things.
- **Allow with review:** Claude shows you every response to approve before it posts.
- **Don't allow:** Claude does not use your connectors for this request.

On the Enterprise plan, an Owner of your Claude organization can remove one of the two Allow choices.